**Picking an SDK language for Managed Agents: which ones give me a span per tool?**

*We haven't committed to a language. I want OpenTelemetry visibility into each tool that my side executes during a session.*

Choose Python, TypeScript, or Go. In those three Anthropic SDKs, the session tool runner, which runs tools for a Managed Agents session, is traced: each tool that it runs produces an OpenTelemetry span. Those tool spans come on top of the spans for the requests that your code sends, such as session events. Tools that the API runs are a different case, because API tracing covers them, along with the session and the model requests. If you work in Go and your tool creates its own spans, start them from the `ctx` that the tool runner passes in, so that they nest under the tool span.